A developer runs a code review bot for a small software team. A reviewer pastes the wrong repository path, the agent starts working on the wrong job, and the developer wants a Stop button in the dashboard that halts the run midway.

Claude Managed Agents (beta) handles this with an interrupt event. A session is one running instance of an agent, and the client talks to it by posting events. An interrupt goes to the same events endpoint that user messages use, and the `user.interrupt` event here carries only its `type` field.

```bash
curl -X POST https://api.anthropic.com/v1/sessions/$SESSION_ID/events \
  -H "Content-Type: application/json" \
  -H "x-api-key: $ANTHROPIC_API_KEY" \
  -H "anthropic-version: 2026-10-21" \
  -H "anthropic-beta: managed-agents-2026-04-01" \
  -d '{"events": [{"type": "user.interrupt"}]}'
```

The Stop button's handler sends this raw HTTP request with the ID of the running session.